Claude Managed Agents is Anthropic's hosted runtime for stateful, tool-using agents. Working with it has two stages. First, a developer defines an agent and a sandboxed environment, and this definition is done once. After that, the developer runs the agent and environment in sessions. A session carries state from one turn to the next: files, tool state and the conversation all persist across turns.